"Will I be left with a bare chat box?" a market analyst asks after hearing that her employer will route Claude through its own cloud provider. She depends on long research jobs and generated reports, and her teammate writes code in the same app.

The deployment they are moving to is Claude Desktop on third-party (3P), the mode of Claude Desktop in which a provider configured by the organization handles inference and billing. It provides the full Claude Desktop experience. Both the Claude tab and the Code tab are there, including file creation, multi-step research, and sub-agent coordination. Unified Claude combines chats and longer tasks into one experience, which covers her quick questions as well as her long jobs.

One difference remains: standard Claude Desktop on a Team or Enterprise plan releases new features more quickly than Claude Desktop on 3P.